The Computer Use tool on Claude Platform is set up with the toolset identifier `computer_toolset_20260801`. Four elements make up that setup: configs, member tools, batch actions, and a `toolset_name` that is carried on results. Integrations written for `computer_20251124` are not left without a path forward, since there are migration steps that take them to `computer_toolset_20260801`.